**Q: How do I hand back readable text and JSON from the same tool call? Using the `mcp` gem.**

Build one `MCP::Tool::Response` that carries both. With the Ruby SDK for the Model Context Protocol (MCP), the first argument is the `content` array and the `structured_content:` keyword holds the data:

```ruby
MCP::Tool::Response.new(
  [{ type: "text", text: text }],
  structured_content: { alerts: alerts }
)
```

Here `text` is a formatted string of weather alerts and `alerts` is an array of alert hashes. The text is for the model to read. The structured content is the same information as JSON, for applications to use directly, and it has to match the tool's declared `output_schema`. In this example the schema requires a top-level `alerts` array, which is why the hash has that key.